`type` and `type_In` are `subTransaction` filters in TRES Finance's GraphQL API that select by sub-transaction type. They take the lowercase FinancialAction value, such as `"gas"`, `"fee"` or `"reward"`, which is the opposite casing from the UPPERCASE `subtxType` enum on a rollup rule. The `tres-rollup-review` skill in the TRES Finance plugin for Claude Code draws two consequences. A rule's `subtx_type` can be counted exactly with `type: "<value>"`, and the rule setting `fees: ONLY` is roughly equivalent to `type_In: ["gas", "fee"]`.